"Show me what Priya did on the kitchen redesign, across both of our divisions," asks a manager at a furniture maker. The developer puts the person, the project and two organizations into a single request for cloud sessions, and the request is refused.

On the Compliance API's list of remote (cloud) sessions, `GET /v1/compliance/apps/sessions/remote`, the `project_ids[]` filter comes with two rules. It cannot appear together with `user_ids[]`, and it needs exactly one `organization_ids[]` value. Breaking either rule returns a 400 `invalid_request_error` with one of these messages:

```text
project_ids[] cannot be combined with user_ids[].
project_ids[] requires exactly one organization_ids[] value.
```

The corrected request drops the user filter and names one organization:

```text
GET /v1/compliance/apps/sessions/remote?project_ids[]=<project id>&organization_ids[]=<organization id>
```

A request with no organization, or with two, fails the second rule, so each division needs its own request.